After a colleague typed her password into a fake login page, the operations head of a payroll company asked how to make a stolen password useless.

Anthropic's security guidance, "Preparing your security program for AI-accelerated offense," recommends tying access to verified hardware rather than credentials. Its standard is direct: "Stolen credentials alone should never be sufficient to gain access."

In practice, production systems and sensitive internal tools should be reachable only from managed employee devices with attested hardware identity, meaning devices whose hardware has been verified. That check is paired with phishing-resistant two-factor authentication (2FA), for which Anthropic names FIDO2 or passkeys. The rule extends beyond people signing in, since even calls between production services should be rooted in hardware identity. Anthropic counts hardware-bound credentials among the controls that hold even when an attacker has unlimited patience.